ZDR, short for zero data retention, does not extend to Agent Skills through the API. Agent Skills are organized folders of instructions, scripts, and resources that add to Claude's capabilities, and the feature is marked as not eligible for ZDR. Skill data follows the standard retention policy instead. Count this among the constraints of the feature when deciding whether to add Skills to a Claude Messages API request.